Two engineers share a workspace for a museum audio-guide agent. One starts a long memory consolidation; the other, clearing out test conversations, assumes that anything in use will refuse to be removed. That assumption is wrong for dreams, the research-preview jobs in Claude Managed Agents that read a memory store and sessions to build a new store.

A dream never changes or deletes its inputs, but it doesn't shield them either. While it is `pending` or `running`, the only guarded action is archiving the dream itself, which returns 400. Deleting an input session mid-run makes the dream fail with `input_session_unavailable`. Archiving or deleting the input memory store does the same with `input_memory_store_unavailable`.

The practical rule for this team is to leave the listed store and sessions alone until the dream reaches `completed`, `failed` or `canceled`.